`advisor-tool-2026-03-01` enables the Claude API's beta advisor tool, which lets an executor model consult an advisor model, and its job continues after the tool leaves `tools`. As long as `advisor_tool_result` blocks remain in the message history, the API needs this header to accept them. Its scope is narrow: it covers the advisor result blocks and does not cover thinking blocks in the same history.